A vulnerability-triage pipeline asks Claude to return each ticket in a fixed JSON shape. The developer arranged for declined requests to go to a second model and then removed all checks for empty replies. One day the parser crashes on a ticket that no second model ever saw.

On the Claude API, a request carrying a schema, as with structured outputs or strict tool use, can get a refusal with no fallback attempt. A refusal is a safety classifier's decline, returned as HTTP 200 with `stop_reason` set to `refusal`, and fallback is the resend to another model. Having fallback configured therefore does not remove the need for detection on schema requests. The pipeline should check first and parse only afterward, discarding any partial output. In the Python SDK:

```python
if response.stop_reason == "refusal":
    details = response.stop_details
    explanation = details.explanation if details else None
    print(explanation or "This request was declined.")
```